A parking garage operator connected Claude to its gate systems from three places: a Helm install with the default name, a second Helm install named `garage-east` on another cluster, and a Docker Compose install on a standalone host. A single pasted script won't shut down all three.

When stopping the stack of a Claude Enterprise MCP tunnel or deleting its credentials, each install is handled with its own cluster context, name and directory. The Helm commands use `values.yaml` and the name `mcp-tunnel`, which suits the first install as written. For the second, `garage-east` replaces `mcp-tunnel` in every step and command, including those on linked pages:

```bash
kubectl -n garage-east scale deployment/garage-east --replicas=0
```

The developer switches to that cluster's context before running it. For the third install, the Docker Compose commands run inside its deployment directory.